Built-in context is the guidance Claude Code gives Claude on its own in a Claude Agent SDK session, such as commit attribution. Turn a piece of it off when your agent provides its own version of the same guidance. Suppose your prompt asks for commit messages like `PROJ-142: fix login redirect` with no trailers. Claude Code still tells Claude to finish each commit message with a `Co-Authored-By` trailer, which leaves Claude with two conflicting instructions for one commit.